Four slash commands let a user call a specific security skill directly instead of describing the task in a prompt. Typing `/scan-configuration` invokes Scan Configuration, `/scan-triage` invokes Scan Triage, `/api-discovery` invokes API Discovery, and `/ci-cd-integration` invokes CI/CD Integration. These four make up the core skills of the NightVision plugin, which is listed in the Claude plugin marketplace.